The `workspace` variant is a nested attribute found under both `items.scope` and `items.source` in the `anthropic_effective_spend_limits` data source of the Anthropic Terraform provider, currently a public beta. Its schema lists a single read-only attribute of type String, named `workspace_id`. That attribute contains the tagged ID of the workspace the spend limit applies to, whichever of the two parent attributes it sits under.